Much of what matters about a warehouse control system lives in the head of its architect, who has little time to spare. A colleague wants that knowledge captured before security scanning starts.

Anthropic's guide "Using LLMs to secure source code" (May 27, 2026), on working with Claude Opus, describes an optional second step of threat modeling: the model interviews someone who knows the system well. The guide suggests Shostack's four questions: What are we building? What can go wrong? What are we doing about it? Did we do a good job?

Order matters. The bootstrap step, which drafts a threat model from code, docs and vulnerability history, should run first. The architect then starts from a draft instead of spending hours researching and building one from scratch. Although optional, the interview adds context the model can't get from code or docs, which improves the threat model.